# The answer to a permission check: `PermissionResult` in the TypeScript Agent SDK

An application built on the TypeScript Agent SDK (`@anthropic-ai/claude-agent-sdk`) can supply a `canUseTool` callback, which replaces the interactive permission prompt. The callback normally settles a request by returning a `PermissionResult`, the type that represents the result of a permission check. It is a union of two shapes, told apart by `behavior`.

```typescript
type PermissionResult =
 | {
      behavior: "allow";
      updatedInput?: Record<string, unknown>;
      updatedPermissions?: PermissionUpdate[];
      toolUseID?: string;
      decisionClassification?: PermissionDecisionClassification;
    }
 | {
      behavior: "deny";
      message: string;
      interrupt?: boolean;
      toolUseID?: string;
      decisionClassification?: PermissionDecisionClassification;
    };
```

The allow shape needs nothing beyond `behavior: "allow"`. Its four other fields are optional: `updatedInput`, `updatedPermissions`, `toolUseID` and `decisionClassification`. The `updatedPermissions` array has a ceiling of 4,096 items, and updates, rules and directories all count toward it.

The deny shape has a second mandatory field, the string `message`. A boolean `interrupt` is optional and exists only on this shape, while `toolUseID` and `decisionClassification` are optional here as they are on the allow shape.

The field `decisionClassification` selects the `source` value that the `tool_decision` event reports for the returned result. It takes one of four strings: `"user_temporary"`, `"user_permanent"`, `"user_reject"` or `"config"`. An app that reaches its decision without prompting the user should set `"config"`, a value that requires Agent SDK v0.3.336 or later.

The callback may return `null` in place of a `PermissionResult` in one case only (Claude Code v2.1.199 or later): the application has already sent the `control_response` over its own channel, echoing `requestId`. In any other case, `null` leaves the tool call blocked indefinitely.